An orchestra's librarian app has uploaded programme notes through the Files API and holds the result in `$file`. Its developer is now unsure how to name things in the message: is the block a "file", and is the key `id`? In the Anthropic PHP SDK, the content block that points to an uploaded file looks like this:

```php
['type' => 'document', 'source' => ['type' => 'file', 'fileID' => $file->id]]
```

Three details need to be exact. The outer block's type is `document`. The nested `source` array has the type `file`. The key carrying the ID is spelled `fileID`, with both of the last letters in capitals. The block goes in the `content` array of a user message passed to `$client->messages->create()`, next to a text block such as `['type' => 'text', 'text' => 'List the composers.']`. Uploading through `$client->files` without a beta header needs SDK 0.43.0 or later.